An integration consultant has installed the Zoom plugin for Claude, from Anthropic's knowledge-work-plugins repository. He reads the list of slash workflows in its README, sees entries like `/start` and `/debug-zoom`, and wonders how the material on shared browsing for support teams is meant to come into play.

That material is the `zoom-cobrowse-sdk` skill, a background reference for the Zoom Cobrowse SDK. Its front matter marks it as not user-invocable and lists six trigger phrases:

```yaml
user-invocable: false
triggers:
  - "cobrowse"
  - "co-browse"
  - "collaborative browsing"
  - "agent assist"
  - "customer support screen share"
  - "zoom cobrowse"
```

The `user-invocable: false` setting fits the skill's stated role: it is a reference for use after routing to a collaborative-support workflow. The triggers cover two spellings of the feature name, the Zoom-specific name, and descriptive phrases such as "agent assist" and "customer support screen share".